The MongoDB Atlas plugin for Claude has a performance feature, listed as "Optimize performance", that draws on the Atlas Performance Advisor. From the Advisor it retrieves three kinds of output: index suggestions, schema recommendations and slow query analysis. The plugin's tool list in the Claude marketplace includes a tool named `atlas-get-performance-advisor`. A user working in Claude can ask for these results in natural language.